`sshHostAllowlist` and `allowedWorkspaceFolders` limit which host-saved Claude Code sessions a Claude Desktop user on Amazon Bedrock can reach with `/resume`. Users can't list or select sessions on a host that `sshHostAllowlist` doesn't allow. If `allowedWorkspaceFolders` is set, they also can't list or select sessions for a folder whose real location on the host is outside that list. An empty list blocks every folder.